A working copy under `/mnt/memory/` is all of a memory store that lives in a self-hosted Claude Managed Agents sandbox (beta). The worker maintains this copy while it serves a session that attached the store, and it syncs changes back to the hosted store. The store itself, with its version history, stays hosted by Anthropic; self-hosting the sandbox does not move it into your infrastructure.